Halfway through a batch of design alternatives, a CAD engineer's run stopped. When she starts it again, some of the documents are already there from the first attempt, and she wants the record to show which ones were not newly made.

The variant manifest in Anthropic's claude-for-manufacturing plugin has a row status for this case. The manifest is the table of variants that `design-space-explore` emits for `trade-study-report`, and version 4 of its contract added the status `reused_existing`. It means a variant document with the same name and parameter values already existed, from a partial batch or a re-run, and was measured rather than created again.

The value joins `generated`, `regeneration_failed`, `skipped` and `hand_authored`. Because the contract requires `status_detail` whenever a row's status is not `generated`, her `reused_existing` rows need that field filled in too.